**Starting a Ruby project on Claude Managed Agents from scratch. How should we split the work between repo config, tooling and app code?**

Put your agent and environment definitions in files under version control, and sync them with `ant apply`, a command of Anthropic's `ant` CLI. That is the recommended workflow, and it divides responsibility in two. The CLI owns the control plane, meaning it creates and updates agents and environments. Your Ruby application owns the data plane, meaning it starts sessions with the agent ID that you stored:

```ruby
client.beta.sessions.create(
  agent: stored_agent_id,
  environment_id: stored_environment_id
)
```

The split works because agents are persistent and can be referenced by ID. The Ruby SDK's own create calls remain available for cases where you must provision programmatically.